What a user wants to reuse indicates which Claude Code feature fits. Reusing the orchestration itself calls for a dynamic workflow, a script executed by the runtime, which is supported on paid plans (Pro turns it on in `/config`), the Anthropic API, Amazon Bedrock, Google Cloud's Agent Platform and Microsoft Foundry. Reusing a worker definition calls for a subagent, which Claude spawns. If the instructions are the reusable piece, that is a skill, which Claude follows. If the team definition is, that is an agent team, whose lead agent supervises peer sessions.